Should an error handler treat a turn as failed when cache diagnostics on the Claude API cannot say what changed? No, since the request went through normal processing. The feature just had no diagnostic information for it, as happens for instance when a very long conversation diverges at a point past the comparison horizon. A developer who sees this repeatedly should turn to the manual prompt caching troubleshooting checks. The `cache_miss_reason` type for this condition is `unavailable`.